A data scientist wants a Claude Managed Agents environment that has her Python analysis libraries while keeping network access narrow. The documented example for `anthropic_beta_environment` in the Anthropic Terraform provider (public beta) shows the pattern:

```terraform
resource "anthropic_beta_environment" "example_beta_environment" {
  name = "python-data-analysis"
  config = {
    cloud = {
      networking = {
        limited = {
          allow_package_managers = true
          allowed_hosts          = ["api.example.com"]
        }
      }
      packages = { pip = ["pandas", "numpy"] }
    }
  }
  description = "Python environment with data-analysis packages."
}
```

Here `allowed_hosts` lists the domains that the container can reach, and `packages.pip` lists Python packages to install. The line `allow_package_managers = true` is needed because, under `limited` networking, `packages` requires it; it permits outbound access to public registries such as PyPI. The name, host and packages are sample values that she swaps for her own.